Before estimating a project for a client, a freelance developer named Keiko wants to know the order of work for a service that listens to live Zoom meetings. She needs the stages from start to finish so that she can split them into tickets.

The partner-built Zoom plugin in Anthropic's anthropics/knowledge-work-plugins repository has a guide to RTMS (Real-Time Media Streams) bots, and it lays out six steps:

1. Trigger RTMS, by REST API or from the Zoom client.
2. Wait for the `meeting.rtms_started` webhook.
3. Connect the signaling WebSocket, using an HMAC handshake.
4. Connect the media WebSocket and subscribe to streams.
5. Process the media data.
6. Monitor the connection mid-stream.

The order matters because the webhook in step 2 carries the WebSocket URLs that steps 3 and 4 connect to. Step 6 covers failures, since a WebSocket close leads to retries with exponential backoff.